A lower `effort` value in `output_config` is how Claude Opus 5.6 code saves tokens where older code disabled thinking. Thinking is always on in Claude Opus 5.6, and the disabled type returns a 400 error there. A Python Messages API call that had `model="claude-opus-5"` and `thinking={"type": "disabled"}` therefore loses its `thinking` argument and gains an effort level:

```python
client.messages.create(
    model="claude-opus-5-6",
    max_tokens=16000,
    output_config={"effort": "low"},
    messages=[{"role": "user", "content": "..."}],
)
```